**A notebook reviewer whose skills come later**

A general prompt and the standard toolset are enough for a Claude Managed Agents reviewer on `claude-sonnet-5-5` that will get its skills from a GitHub repository. Those skills arrive when a session on an Anthropic-hosted `anthropic_cloud` environment mounts the repo, so the definition leaves them out.

```python
prompt = (
    "You review notebooks in the repository mounted under /workspace. "
    "When the repository provides a process for a task, follow it."
)
reviewer = client.beta.agents.create(
    name="cookbook_reviewer",
    model={"id": "claude-sonnet-5-5"},
    system=prompt,
    tools=[{"type": "agent_toolset_20260401"}],
    betas=["managed-agents-2026-04-01"],
)
```

The Python SDK's beta method `client.beta.agents.create` builds this agent.